A brewery chain cancelled an event-planning assistant last spring and is now returning. The vendor had archived the chain's record, and the developer wonders whether to reuse that old ID, and who at the chain should click approve.

Three parameters in the Claude Platform OAuth pushed authorization request (PAR) settle this; the service is in beta and can change.

```
connection_type=organization_shared
connection_auth_target=platform
user_profile_id=<ID of a non-archived user profile>
```

`user_profile_id` must identify a user profile in the vendor's own organization that represents the customer and isn't archived, so the archived profile's ID doesn't qualify. `organization_shared` means an administrator approves the connection for a whole organization, so the link goes to the chain's administrator. `platform` means the connection's requests route to the owner of the OAuth app, which is the vendor.